**Design note: a wrapper script that pins `ant` to one login profile**

*Goal.* Our engineers call the Claude API through the `ant` CLI, and a shared script must always run under the stored login profile named `reporting`. It must not change anyone's default profile.

*Selecting the profile.* The CLI has two ways to use a named profile for one command: the flag, as in `ant --profile reporting models list`, and the variable, as in `ANTHROPIC_PROFILE=reporting ant models list`. Neither touches the default.

*The risk.* Several laptops still export an old `ANTHROPIC_API_KEY` or `ANTHROPIC_AUTH_TOKEN`. This is the most common `ant` auth trap, since such a variable beats every profile. Starting with `ant` 2.17.0, a profile given through `--profile` is exempt, but one given through `ANTHROPIC_PROFILE` is not. The CLI reports the override in a note on stderr, so the wrapper must never discard stderr.

*Rejected option.* Blanking the key looks tidy but fails:

```sh
ANTHROPIC_API_KEY="" ANTHROPIC_PROFILE=reporting ant models list
```

An empty value still takes its place in the precedence order, and the request authenticates with an empty key.

*Chosen option.* The wrapper removes both variables for the one process, which also covers machines on versions older than 2.17.0:

```sh
env -u ANTHROPIC_API_KEY -u ANTHROPIC_AUTH_TOKEN ant --profile reporting "$@"
```

*Why removal matters for the variable form too.* From `ant` 2.17.0, naming a nonexistent profile in `ANTHROPIC_PROFILE` is an error, except when `ANTHROPIC_API_KEY` or `ANTHROPIC_AUTH_TOKEN` is set. A leftover key would therefore hide a misspelled profile name.

*Verification.* Each engineer runs the wrapper once with the arguments `auth status` and confirms which credential source won.